**Q: Suppose my QC results look odd, or I want to understand why the filtering works the way it does. Where does Claude turn for more detail when it's using the single-cell RNA QC skill?**

It turns to a reference file that ships with the skill: `references/scverse_qc_guidelines.md`. The single-cell-rna-qc skill, part of the bio-research plugin in Anthropic's knowledge-work-plugins GitHub repository, instructs Claude to load this file in two situations. One is when a user needs a deeper understanding of the quality-control methodology, and the other is when troubleshooting QC issues in single-cell RNA-seq data. The skill points to the file for detailed QC methodology, parameter rationale and troubleshooting guidance.